**Q: Nothing is sent to the Claude Messages API while my app sits on a `wait` call, so I can hold it for hours with no side effects, right?**

There's one to plan for if you use prompt caching: a wait that outlasts the cache's lifetime loses the cache. With async tools, `wait` is the tool that Claude calls when it has nothing else to do or say until a slow tool's result arrives, and holding it means leaving it unanswered. No request or connection is open during that time, and the API measures no timeout.

You control how long a hold lasts. Its time limit is the smaller of Claude's `timeout_seconds` and the wait tool's `max_wait_seconds` (an integer from `1` to `86400`), and your application applies it. After you answer, Claude can call `wait` again.